# How to Write Up Products and Customers with the initiating-coverage Template

These steps follow the equity research initiation report template in the initiating-coverage skill, part of the equity-research plugin in Anthropic's anthropics/financial-services repository.

**1. Describe the technology.** Open Core Technology/Products with an overview of the core technology or platform.

**2. Profile each major product.** Repeat this block once per product:

```
[Product Name]

Description:
[What it does, key features]

Target Customers:
[Who uses it, use cases]

Pricing Model:
[How it's priced, typical contract values]

Competitive Positioning:
[How it compares to alternatives]

Traction:
[Customers, revenue, growth metrics]
```

**3. Add the roadmap.** Finish the product pages with future products and features in development.

**4. Characterize the customer base.** In Customers & Distribution, give the total customer count, the split among Enterprise, Mid-Market and SMB (small and medium business) segments, a geographic breakdown, and case studies or testimonials.

**5. Explain go-to-market strategy.** Cover sales channels (direct, partner, etc.), the sales cycle and CAC (customer acquisition cost), key partnerships for distribution, and marketing strategy.

**6. Report Customer Economics.** Four metrics belong here: the LTV/CAC ratio (customer lifetime value over acquisition cost), net retention rate, churn rates and expansion rates.

**7. Chart operating metrics later in the report.** The Financial Analysis & Performance pages include a Key Operating Metrics Dashboard, a multi-panel chart of 3-4 metrics. Its listed metrics are customer count or user growth, ARPU (Average Revenue Per User) or ACV (Annual Contract Value), customer cohort retention or net revenue retention, and LTV/CAC, magic number or another unit economic metric. Customer count, retention and LTV/CAC can therefore appear both in the customer pages and in the dashboard.